**Q: Every Claude Academy enrollment I've fetched has a user in `actor`. Can I read the email straight off it and skip any checks?**

Check `actor.type` first. In a `BetaAcademyEnrollment`, returned by the Claude API's beta List Academy Enrollments endpoint (`GET /v1/organizations/academy/enrollments`, for Claude Enterprise organizations without HIPAA readiness enabled), `actor` identifies the member the enrollment belongs to. Its defined form is the `BetaAcademyEnrollmentUserActor` object:

```json
{
  "email_address": "user@example.com",
  "type": "user_actor",
  "user_id": "user_01WxYzAbCdEfGhJkMnPqRsTu"
}
```

Other actor types can be added, so code that skips the check relies on a shape that may not be the only one. Confirm that `type` is `user_actor` before reading `email_address` or `user_id`, and give unfamiliar types their own branch.